An engineering manager is drafting a budget for an automated language port. She needs a rough picture of how many helper agents a small job involved, what each did, and how many tokens they used.

Run 1 of the Claude Code Migration Kit, which ported the 1,425-line toml 0.10.2 library from Python to TypeScript on 2026-06-10, recorded its agent topology in the run notes. It used 1 inventory proposer, 2 skeptic reviewers working in separate contexts on disjoint batches, and 1 fix agent. The bakeoff, a comparison of two translations, used 2 translators, with translator B quarantined in a scratch directory outside the repo, and 1 diff inspector. Translation used 3 implementers. The total was about 1.1M subagent tokens. Her estimate should allow for the fact that this run skipped Step 3's per-file adversarial review, which the notes say production runs must not skip.